**App container has no Google credentials by design**

*A sidecar proxy stamps the access token on outbound traffic. Should I feed the SDK a dummy token provider so it starts up? This is C#, calling Claude Models on Google Cloud (Anthropic managed).*

Skip the dummy and set `GoogleCloudClientOptions.SkipAuth`. This setting exists for requests that go through a proxy that attaches the token, and with it the client sends no `Authorization` header.

You can't combine it with the credential options, such as a token provider or a Google credentials object, so the placeholder provider has to go.

Other SDKs name the setting `skip_auth` (Python), `skipAuth` (TypeScript and PHP), `SkipAuth` (Go), `.skipAuth()` (Java), and `.auth(Auth::None)` (Rust). The `ant` CLI has no equivalent.